Rosa administers the Claude Platform account for a small travel agency. A developer on her team wants their trip-planning assistant to answer questions about current events at destinations, and he asks her whether anything has to change on the account before he starts coding.

The feature he needs is Claude's built-in web search tool, available through the Claude API. It lets Claude search the internet for current or specialized information while answering a user's question. One administrative step comes first: the organization must enable the Web Search tool in the settings console before anyone uses it. Rosa finds that setting at https://platform.claude.com/settings/capabilities and turns it on. After that, the developer can add the tool's schema to his API calls.